At a game studio, an agent launches regression tests through a custom tool, and the application holds back every tool result of that turn until the tests end. Players' bug reports wait unexamined in the meantime. Async tools on the Claude Messages API remove the hold-up on Claude Opus 4.8 and newer models. The application starts the job and answers the call right away, in a `user` message whose `tool_result` block carries `"status": "running"`:

```json
{ "role": "user", "content": [
  { "type": "tool_result", "tool_use_id": "toolu_01", "content": "Started job 12. The tests are still running.", "status": "running" }
] }
```

That status leaves the call open, so Claude can call other tools or tell the user what is happening. The outcome goes in a later `tool_result` block for `toolu_01`. The request's `tools` must include the wait tool, `{ "type": "wait_20261101", "name": "wait" }`.